Halfway through connecting Discord to Claude Code, Renée, a freelance translator, got interrupted by a client call. An hour later she has no idea which step comes next.

The `/discord:configure` skill in the Discord plugin from Anthropic's `claude-plugins-official` repository ends its status report with a concrete next step chosen from her state. If no token is saved, it says to run `/discord:configure <token>` with the bot token from the Developer Portal → Bot → Reset Token. If the token is set, the policy is pairing and nobody is allowed yet, she should DM her bot on Discord; it replies with a code that she approves with:

```
/discord:access pair <code>
```

If the token is set and someone is already allowed, the message reads: "Ready. DM your bot to reach the assistant." Renée only needs to run the bare command and follow that last line.